Suppose a user chooses a "Plan a vacation" template and enters a budget of 3000 for 2 travelers. A Model Context Protocol (MCP) client passes those numbers to the server as the strings `"3000"` and `"2"`, because prompt arguments have no types. They travel in an `arguments` object, alongside the prompt's `name` and `_meta`, as the `params` of a JSON-RPC call whose method is `prompts/get`. The excerpt below, for protocol version 2026-07-28, leaves out the `_meta` that a complete request carries.

```json
{
  "method": "prompts/get",
  "params": {
    "name": "plan-vacation",
    "arguments": {
      "origin": "New York",
      "destination": "Barcelona",
      "departureDate": "2027-06-15",
      "returnDate": "2027-06-22",
      "budget": "3000",
      "travelers": "2",
      "interests": "beaches, architecture, food"
    }
  }
}
```